# Troubleshooting: Claude Code couldn't restart

**Symptom.** Claude Code exits with status 1 and prints one of these lines:

```text
Claude Code couldn't restart. Your conversation is saved. Start Claude Code again and run /resume to pick it up.
```

```text
Claude Code couldn't restart. Start Claude Code again.
```

**Cause.** Claude Code was relaunching itself, for example to enter or leave fullscreen rendering after `/tui`, and the new process failed to start. The longer message means the conversation is on disk and can continue from where it stopped. The shorter one appears when there was no conversation to reopen, such as when `/tui` was the first thing typed in a new session.

**Recovery.**

1. Run `claude` in your shell. After the shorter message, this is the whole fix.
2. After the longer message, run `/resume` in the new session and select the conversation.
3. If the conversation is missing from the list, widen the session picker.

**If it keeps happening.** Launch with a debug log:

```bash
claude --debug-file claude-debug.log
```

Should a restart from that session fail, open `claude-debug.log` in the directory you launched from and look for the `Failed to relaunch:` line. It holds the operating system's error, and it belongs in your report of the problem.

**A similar message with a different meaning.** `Can't restart while work is running or Remote Control is connected` is not a failed relaunch. Claude Code didn't restart at all, the session continues exactly as it was, and the message itself states the fix to follow.